A travel-booking chatbot serves customers across Europe. Its developer wrote a small router that alternates between Frankfurt and Paris, and is tired of maintaining it.

Claude in Amazon Bedrock handles this with an inference profile, which routes requests across multiple regions within one geography. There are four profiles:

| Profile | Regions |
| --- | --- |
| US | `us-east-1`, `us-east-2`, `us-west-1`, `us-west-2`, `ca-central-1` |
| EU | `eu-central-1`, `eu-central-2`, `eu-north-1`, `eu-south-1`, `eu-south-2`, `eu-west-1`, `eu-west-2`, `eu-west-3` |
| JP | `ap-northeast-1`, `ap-northeast-3` |
| AU | `ap-southeast-2`, `ap-southeast-4` |

The EU profile suits the chatbot, since both Frankfurt (`eu-central-1`) and Paris (`eu-west-3`) list it. Two details are easy to miss. Canada (Central) is listed with the US profile, and the EU group includes London (`eu-west-2`) and Zurich (`eu-central-2`). These regions apply to the Messages API on the `bedrock-mantle` endpoint.